Ingrid, a DevOps lead, is preparing a settings template for new hires who will connect Claude Code to Zoom. She wants every value named correctly, so that nobody has to guess.

The MCP OAuth setup guide in the partner-built Zoom plugin for Claude lists five environment variables for the Zoom MCP setup:

```bash
ZOOM_CLIENT_ID=your_client_id
ZOOM_CLIENT_SECRET=your_client_secret
ZOOM_MCP_ACCESS_TOKEN=your_access_token
ZOOM_DOCS_MCP_ACCESS_TOKEN=your_docs_access_token
ZOOM_REFRESH_TOKEN=your_refresh_token
```

The client ID and secret come from the General app created at marketplace.zoom.us. `ZOOM_MCP_ACCESS_TOKEN` holds the token for the main Zoom MCP connector, and `ZOOM_DOCS_MCP_ACCESS_TOKEN` holds the one for the dedicated Zoom Docs MCP connector. `ZOOM_REFRESH_TOKEN` holds the refresh token, which is replaced after a successful refresh.